A new tech lead, Tomasz, hears teammates say they extended Claude Code by installing a single add-on. He wants to know what such an add-on can actually contain before he tries one in VS Code.

These add-ons are plugins. A plugin adds skills, hooks, and MCP servers to Claude Code. MCP stands for Model Context Protocol, and an MCP server gives Claude access to external tools, databases, and APIs. Installing a plugin is therefore one way to get an MCP server, alongside adding one directly through the `/mcp` dialog.

To see what he can install, Tomasz opens the chat panel of the Claude Code VS Code extension and types `/plugins` in the prompt box. In the dialog that appears, he clicks **Install** on the row of the plugin he wants and selects a scope.